**Receiving the original-language text of a Zoom live transcription**

An app that wants live transcription content in the language originally spoken in the meeting can switch that delivery on through the caption controller of the Zoom Meeting SDK for Windows. The Zoom plugin's captions example (anthropics/knowledge-work-plugins) does so while starting translated transcription, and prints "Failed to enable spoken language content: " with the error value if the result is not `SDKERR_SUCCESS`. The switch is `EnableReceiveSpokenLanguageContent()` on `IClosedCaptionController`, called with `true`.

```cpp
err = g_captionController->EnableReceiveSpokenLanguageContent(true);
```